Letting Claude work with local files or native applications begins with downloading and installing the Claude Desktop app. Inside the app, Settings > Extensions shows what is available to browse, and clicking Install adds the chosen item. Some of them have further setup steps of their own, which the user completes afterward. The local connectors installed through this menu are called desktop extensions.